**Missed the Claude Sonnet 4.5 notice while on leave**

*Hi! I was away all autumn and came back to a note saying "Sonnet 4.5 is going, deal with it." Which model am I supposed to use, and are there steps written down somewhere?*

Use Claude Sonnet 5.6, with the ID `claude-sonnet-5-6`. Anthropic named it the recommended replacement for `claude-sonnet-4-5-20250929` in its September 30, 2026 notice. The steps are in the Claude Sonnet 5.6 migration guide.

The deadline has passed: Claude Sonnet 4.5 was retired on Anthropic-operated platforms on November 30, 2026, along with its dateless ID `claude-sonnet-4-5`, and requests to a retired model fail. It stayed available as a deprecated model on Amazon Bedrock (`bedrock-runtime`), which is partner-operated and sets its own dates.